A 400 error when creating a scheduled deployment on Claude Platform on AWS can mean that the agent has no IAM role assigned. On that platform, every run of this beta Managed Agents feature creates its session as a role in your AWS account. The role is supplied at agent creation as `{"type": "aws_role", "role_arn": "arn:aws:iam::123456789012:role/example-role"}`, set in the `execution_identity` field.